The instrument-data-to-allotrope skill in Anthropic's bio-research plugin keeps a table of common mistakes made when producing Allotrope Simple Model (ASM) output, each paired with a correct approach. Three concern formatting. Writing the manifest as an object is a mistake; it should be a URL string. Lowercase detection types are a mistake; the skill says to use "Absorbance", not "absorbance". For emission, "emission wavelength setting" is the wrong field name and "detector wavelength setting" is the right one.